**One flagged message fails while others load**

Imagine that most flagged messages come back normally from the Safety Cases API, yet one read fails. That failure may go away, so a later retry is worthwhile once you've confirmed that the request respects the limits on message reads. Should the message remain unreadable, turn to a different way of investigating it. This is the procedure for a 404 error that affects only part of your message reads.